# How to end a person's OAuth tokens in several Claude Enterprise organizations

The Admin API's member sign-out, `POST /v1/organizations/users/{user_id}/sign_out` (beta, header `anthropic-beta: admin-user-sign-out-2026-10-08`), reaches across organizations for some things and not for others. One call covers sessions, trusted devices, and push-notification registrations in all of the person's organizations and on any individual plan, since those belong to the account. OAuth tokens, which apps such as Claude Code hold, are the exception: a call ends only those issued for the calling organization.

1. **Gather one key per organization.** A `write:members` key works only in the organization where it was created. An existing key is still usable if its creator has since changed role or left the organization.
2. **Look up the user ID once.** The person's `id` is the same in every organization.
3. **Send the request in each organization**, authenticating with that organization's key.
4. **Read any failure.** A 404 says that this organization has no member with that ID. A 403 says the key lacks `write:members`. A 401 says the key is missing, invalid, or deleted, or that it was created for a parent organization and isn't bound to a single organization.
5. **Allow for a delay.** Claude Code and third-party apps holding an ended token must sign in again. The token nearly always stops at once, but it can take up to an hour.

One category survives all of these calls. OAuth tokens issued to the person's account, and not to any organization, continue to work, and this endpoint has no way to end them.